**Claude's Connectors for Creative Software**

A connector, in Claude's product vocabulary, is a link between Claude and another piece of software. In a Claude changelog entry titled "New connectors for Blender, Adobe, Ableton, and other creative tools," Anthropic announced a group of these links aimed at the programs people already use to make things. The entry is filed under the Plugins feature and the Design department.

Eight names make up the group: Ableton, Adobe for creativity, Affinity by Canva, Autodesk Fusion, Blender, Resolume Arena and Wire, SketchUp, and Splice.

These connectors are not copies of one another with different labels. There is no single function that all eight perform; each one's job is set by the tool on the other end. Two examples show how far apart they can be.

The Blender connector concerns scripting and reference material. It offers a natural-language route into Blender's Python API and into Blender's documentation. The Blender developers built this connector themselves.

Adobe for creativity works at a different scale. It brings more than 50 tools drawn from across Creative Cloud apps, and Photoshop, Premiere, and Express are among the apps included.

A reader who learns what the Blender connector does has therefore learned little about the Adobe one, because the capabilities follow the software being connected.